**Vendor-specific fields with no ASM term**

Some instrument fields have no standard term in the Allotrope Simple Model (ASM). A liquid handler's `probe`, `pod`, `source labware name` and `destination labware name` are examples. In the field classification guide of the Bio-Research plugin's instrument-data-to-allotrope skill, these four sit together in one object, next to `"device type": "liquid handler"` within a `device control document` entry. That object is the `custom information document`:

```json
"custom information document": {
  "probe": "2",
  "pod": "Pod1",
  "source labware name": "Inducer",
  "destination labware name": "GRP1"
}
```